The belief that AI should free people to follow their heart is the stated foundation of one company on Anthropic's Problem Solvers page. Its co-founder and CTO, Kay Zhu, lives that belief at home by fully supporting his teenage son's study of commercial dance instead of computer science. The product he built on the idea is Genspark, an all-in-one AI workspace for business.